Turning telemetry off does not stop a Claude Code user from running the guided setup for auto mode, and neither does working behind the Claude apps gateway. Sessions on Amazon Bedrock, Google Cloud, and Microsoft Foundry can run it as well. Anthropic's Claude changelog lists all of these as cases where the command for that setup, `/auto-mode-setup`, now works.